`get_crypto_bars`, `get_crypto_instruments` and `get_crypto_snapshot` are crypto tools that come with the Webull plugin for Claude. They appear in the tool list of Webull's entry in the Claude marketplace on claude.com, alongside watchlist, account, analyst, event and futures tools. The plugin connects a user's Webull account to Claude for exploring global financial markets in conversation.

```
get_crypto_bars
get_crypto_instruments
get_crypto_snapshot
```